**How to reuse the monitoring tools you already run for Claude traces**

OpenTelemetry tracing for the Claude API is designed to feed an observability platform that you already have. These steps check whether your current tools qualify before you buy another one.

1. **List what your teams open every day.** Include the dashboards that engineers use and the tools that product staff use.

2. **Compare the engineering tools with Anthropic's partners.** Datadog, which describes itself as AI-powered observability and security, is one. Dynatrace, New Relic and Honeycomb are partners as well. For teams that prefer open tooling, Elastic is built on open source, and Grafana Cloud is an open observability platform that is fully managed.

3. **Compare the product tools.** Mixpanel receives Claude traces tied to your users. PostHog, an all-in-one platform for building successful products, is also a partner.

4. **If nothing matches, ask one question of each vendor:** does it accept the OpenTelemetry Protocol (OTLP)? A yes is enough. Partner status is not a requirement for receiving traces from the Claude API or the Anthropic SDK.

5. **Pick the kind of tracing.** SDK tracing means registering a tracer provider in code, and it captures client tools run by the tool runner. API tracing means an Admin adds a destination in the Claude Console or with the Admin API, and it captures server tools and Managed Agents turns. API tracing works on the Claude API, Claude Platform on AWS and Claude Models on Google Cloud (Anthropic managed). With both, a request's SDK and API spans (the individual steps of a trace) appear in one trace.

6. **Check the content mode.** Metadata only is the default. Full content adds prompts and responses, which your platform stores under its own access and retention settings.